Repeatedly fetching a session just to watch its token counts and list cost grow is unnecessary in Claude Managed Agents (beta). Those cumulative totals are also delivered as an event, which a client can take from the session stream or look up later in the event history. It contains the `usage` object (`Usage` in C# and Go), and a session with a budget gets its `budget` (`Budget` in C# and Go) included alongside. The event's type is `session.usage`.